A telescope-control program for hobby astronomers opens a browser so the user can log in with a Claude account. The company's server receives the redirect, and the program asks that server every few seconds whether the login has finished.

This design is unsafe for Sign in with Claude (beta). The server can confirm that `state`, the stored value that ties a callback to its request, matches, but a match doesn't show who approved. Anyone can start a sign-in in their own copy of the program and send its link to someone else. Once that person approves, the sender is signed in as them.

A back end must not take the callback and pass the result to a waiting app, by polling or otherwise. The sign-in finishes on the device that started it: the program creates `state`, opens the browser, receives the callback and checks `state` and `iss` itself.